An executive assistant prepares a quarterly board pack with three pieces: a deck, a workbook and a printed report. Rules for slides say nothing about spreadsheet cells, so she asks how one set of brand instructions for Claude can cover all three.

The applying-brand-guidelines example skill in the claude-cookbooks repository handles this by format. A skill is a package of instructions, code and resources that Claude loads for a task. This one sets separate document standards for three file types. PowerPoint presentations get slide templates and layout rules. Excel spreadsheets get cell formatting standards and chart defaults. PDF documents get page layout and section formatting.

The values differ between formats while drawing on the same sample Acme Corporation palette. Slides use 0.5-inch margins, for instance, and PDFs use 1-inch margins. Each piece of her pack maps to one of the three sets.